Curators at a museum generate audio-guide scripts and review them in a two-column screen: Claude's planning on the left, the script on the right. The developer, reading raw events from the Messages API, wants to know which part arrives first and where one part ends.

With adaptive thinking and `display: "summarized"`, a response in which Claude thinks streams the thinking block ahead of the text block. Each content block has an `index` and its own opening and closing events. A `claude-opus-5-6` stream follows this order:

- `content_block_start` at index 0, type `thinking`
- `thinking_delta`, then `signature_delta`, at index 0
- `content_block_stop` at index 0
- `content_block_start` at index 1, type `text`
- `text_delta` at index 1
- `content_block_stop` at index 1

The left column is complete at the first stop event. Claude decides whether to think, so the code should route by block type and not by a fixed index.